# Four matter-workspace subcommands compared

The privacy-legal plugin in Anthropic's claude-for-legal GitHub repository includes a skill called matter-workspace, which keeps one client's or engagement's context apart from every other. Each matter is a folder under `matters/`, named with a slug (a lowercase, hyphenated name). The `Active matter:` line in the practice-level CLAUDE.md, the plugin's practice profile, records which matter is in use. Besides `new`, the skill has four subcommands, each invoked as `/privacy-legal:matter-workspace` followed by its name.

| Subcommand | First step | Effect on `Active matter:` | Other result |
|---|---|---|---|
| `list` | Enumerates `matters/*/matter.md` | No edit; the active matter is marked `*` | Prints a table of matters |
| `switch <slug>` | Confirms `matters/<slug>/matter.md` exists | Becomes `Active matter: <slug>` | Shows the matter.md summary |
| `close <slug>` | Confirms `matters/<slug>/` exists | Reset only if the closed matter was active | Logs the closing and archives the folder |
| `none` | Goes directly to the setting | Becomes `none — practice-level context only` | Confirms with the user |

For `list`, status comes from each file's front-matter or first few lines. The printed columns are Slug, Client, Matter type, Status, Opened and Active, and anything in `_archived/*` appears under its own "Archived" heading.

When `switch` finds no matching matter.md, it offers `/privacy-legal:matter-workspace new <slug>`. The summary it shows after a successful switch lets the user check that the right matter is now active.

The `close` subcommand appends a "Closed" entry with today's date to the matter's `history.md` and then moves the folder to `matters/_archived/<slug>/`. If that matter was the active one, the line receives the same value that `none` writes: `none — practice-level context only`.